# How to give every Claude Code user a remote MCP server

An administrator can supply remote MCP (Model Context Protocol) servers to everyone in an organization with the `managedMcpServers` setting.

1. **Check the version.** The key requires Claude Code v2.1.259 or later.

2. **Use managed settings.** These are the settings that your organization deploys, and they are the only place where the key works. In user, project or local settings, Claude Code ignores it and gives a warning.

3. **Write one entry per server.** The value is an object whose keys are server names. Each entry takes the same shape that an `http` or `sse` server has in a `.mcp.json` file. A `url` starting with `https://` is required. You can add `headers`, `oauth` and the other HTTP and SSE options if the server needs them.

4. **Deploy the file.** This `managed-settings.json` provides a single HTTP server called `search`:

```json
{
  "managedMcpServers": {
    "search": {
      "type": "http",
      "url": "https://search.example.com/mcp"
    }
  }
}
```

5. **Recheck any entry that doesn't show up.** Claude Code drops entries that fail validation.

After rollout, users still have the servers that they added on their own. They may turn a provided server off, but they can't edit or remove it.

Two environments don't read the key: the Code tab of the Claude Desktop app on a third-party deployment, and that app's Cowork sessions. If you never set `managedMcpServers`, it stays unset and managed settings provide no servers.